**Plugin and credential: connecting an MCP server to Claude Tag**

**Plugin and credential** is the setup for MCP servers that need a credential type other than a sign-in or fixed headers. It takes two steps:

1. Add a plugin whose `.mcp.json` points at the server URL, from the organization's library or skills repository, wherever the server should be available. The plugin tells Claude that the server exists and how to call it.
2. Where the plugin applies, add a custom connector for the server's host, for example **OAuth 2.0 client credentials** with **Allowed websites** set to `your-mcp-host.example.com`. This lets the call leave the sandbox with auth attached.